**The `workers_polling` field in work queue statistics**

`workers_polling` reports how many workers have polled for work in the last 30 seconds. It is a number or null, and it is one of the fields of the `BetaSelfHostedWorkQueueStats` object returned by the Claude API's beta Get Queue Statistics endpoint, `GET /v1/environments/{environment_id}/work/stats`. The field has a prerequisite: `worker_id` must be sent with poll requests.